**Auditor-style question: is there a `workflows.retrieve()` I'm missing?**

*I searched the SDK's beta namespace for a way to download the plan my Claude Managed Agents agent wrote for a dynamic workflow run. Nothing. Wrong keyword?*

You aren't missing a method. In Claude Managed Agents (beta), a dynamic workflow is the plan of phases and threads that the agent writes for a run, and the Claude API doesn't return it on any endpoint or event stream. The one way to get its text is to ask the agent that wrote it, with a `user.message` in the same session once the work is done. That request is a paid turn in the session, so if the session belongs to someone else, tell them and get their approval first, unless an approval they already gave covers it.